**An enforced restart that came later than the deadline**

Yusuf enforces restarts of Claude Desktop after a set number of hours. One engineer's Mac restarted well after the time was up, and Yusuf wonders whether enforcement failed. The engineer had a long command running in a Terminal tab.

The key is `relaunchEnforcementHours`. From Claude Desktop v20.12914.0 (2026-12-31), when its time was up, the restart also waited up to 6 hours for uploads, imports, and commands in a Terminal tab. It waited up to 6 more while a Mac's keychain was locked, not counting sleep. The running command accounts for the engineer's delay.

Yusuf can plan his rollouts around these waits. The value `0` behaves differently: with `0`, the restart doesn't wait for uploads, imports, Terminal commands, or a locked keychain.